Claude for Manufacturing, an Anthropic plugin, links its skills into five chains, each a sequence of steps:

| Chain | Path |
|---|---|
| RFQ to quote | customer-inquiry-intake → data-consolidate → design step in Fusion → quote-build, four gates |
| Inspection to CAPA | ncr-writeup → root-cause-capa |
| Morning plant pulse (scheduled) | data-consolidate → daily-production-report |
| Breakdown to next report | breakdown-diagnosis → daily-production-report |
| Supplier escape to alternate source | ncr-writeup → root-cause-capa → supplier-quote-request |

RFQ means request for quote, CAPA means corrective and preventive action, and Fusion is Autodesk Fusion.